**Support thread: agent sessions that the workspace limit did not catch**

**Customer:** We run Claude Managed Agents sessions in the Default Workspace, which has a spend limit. Some of that usage doesn't seem to count against it. Is this a bug?

**Reply:** It is a known exception. A workspace spend limit is the final backstop on a whole workspace, but on the Default Workspace it can miss some usage, and Managed Agents sessions are one example. The organization's spend limit covers that usage.

**Customer:** That protects the account. Can we also stop one session that runs away?

**Reply:** Yes, with a Managed Agents session budget, which is a hard dollar stop on that session. Its amount is given in cents, so "500" means $5.

**Customer:** Will these bring down what each task costs us?

**Reply:** No. The session budget and the workspace limit both cap the damage, and neither saves per-task money. The budget control that does save money is the task budget on the Claude API, a token budget that the model can see and pace its work against. It is advisory, so it can't replace a hard stop, and you need to verify on your own tasks that Claude adheres to it.

**Customer:** Can we add one today?

**Reply:** Check your model first. Task budgets are in beta, they aren't available on every current model, and they carry a streaming requirement. Confirm all of that before wiring the feature in, and expect some tradeoff in quality, which your eval should measure.